**Q: I validate that Claude's reply from the Messages API is A, B or C. When validation fails, do I just retry blindly?**

Look at the response's `stop_reason` first, because the right move depends on it.

- `max_tokens`: the response may contain no `text` block at all. Increase `max_tokens` and send the request again. On a model such as `claude-opus-5-6`, where thinking is on by default, thinking tokens count toward that limit.
- `refusal`: Claude declined to respond. You can retry the request on another model. The response also includes a `stop_details` object that identifies the policy category behind the refusal.
- Anything else, such as `end_turn`: resend the request or report the failure.

A plain resend fits only the last case. The first calls for a changed limit, and the second for a different model if you retry.